A school principal, Dolores, juggles staffing, parent emails and district deadlines. When a friend suggested an AI agent that reaches out on its own, she asked a practical question: what would she actually see and use over an ordinary day?

In Claude Duet, Anthropic's app where Claude acts as a proactive agent for busy professionals, a day includes three named pieces. There is a morning brief. There is a Tasks tab. And there is one continuous message thread. Anthropic listed these together when describing what a day with Claude Duet looks like, "from the morning brief and Tasks tab to one continuous message thread," as a topic for its webinar scheduled for Dec 17, 2026. Those three elements are what Dolores would watch for in a walkthrough of the app.